**Compaction (beta) and `max_tokens` on Claude Opus 5.6**

Compaction, a beta feature, has the model write summaries, and Claude Opus 5.6 writes long ones. A low `max_tokens` can leave a summary cut off or missing. For any request that can compact, use a limit of at least 16,000, and at `xhigh` or `max` effort use at least 64,000. The field is `maxTokens` in Java and PHP and `MaxTokens` in C# and Go. The minimum setting below `xhigh` effort looks like this in the request body:

```json
"max_tokens": 16000
```